**Where tab and download news goes when a browser call fails**

With the Claude API's browser use tool (`browser_toolset_20260801`), an executor reports tabs and downloads in a `browser_state` content block. Failed calls are the exception. A failure goes back as a plain error `tool_result` with `is_error: true`, explanatory text, the echoed `toolset_name`, and no `browser_state`. The API rejects that block on an error result with `invalid_request_error`.

Take a turn in which Claude batches `left_click` on `ref_3`, then `type`, then `key`. The element reference is stale, so the click's result is:

```json
{
  "type": "tool_result",
  "tool_use_id": "toolu_01D7FLrfh4GYq7yT1ULFeyMV",
  "toolset_name": "browser",
  "is_error": true,
  "content": "Error: ref_3 is stale or not found on the current page. Re-read the page to get fresh references."
}
```

The `type` and `key` calls each receive a separate error result with `"toolset_name": "browser"` and the content `Not executed: an earlier action in this turn failed.` All three results are errors, so none can carry browser state.

Now suppose that a tab opened and a download finished during the failed click. Both wait for the next successful result. The tab shows up in that result's `tabs` inventory with no `tab_opened` entry, and the download event is reported in its `state_changes`.

That later block faces the usual validation. It must answer a browser member call and be the only `browser_state` in its result. A non-empty `tabs` needs unique `tab_id` values and exactly one active entry, and fields must respect their limits. In `state_changes`, the API refuses two entries for the same `download_id`, fields that an entry's `type` doesn't declare, a `tab_opened` for a tab missing from `tabs`, and an empty array. Silence is expressed by omitting the field or the block.